Coinbase had four future plans for AI, as listed in Anthropic's case study on its use of Claude. It planned to expand personalized support enriched with customer data, apply AI across more business functions, and develop custom fine-tuned models for specialized tasks. It also planned to explore AI applications in crypto trading, security, and product development.